A runner asks her training app to swap Tuesday's session while Claude is paused for a slow race-plan calculation. The app queues her message until the timer expires.

With async tools on the Claude API, on supporting models, a user message ends the hold on a `wait` call. The application answers that call with an ordinary `tool_result` and puts the runner's text last in the same message, after any late results (later results for slow calls). If a call stays running, Anthropic recommends ending the answer's `content` with a space and then this text:

```text
If a message from the user follows that you have not answered and it needs a tool call, make that call now. Otherwise write your reply in a response with no call, even if you can only say that the work is still running. Do not call wait in that response.
```